**The upgrade option is missing from the list**

Sofia, an Admin at a publishing house, wants to raise an editor's usage limits in Claude. She opens the editor's row in Organization settings > Members, clicks the dropdown, and sees no Premium option. She suspects a bug.

This behavior is expected on a legacy seat-based Claude Enterprise plan, where Standard seats carry the base limits and Premium seats carry higher ones. The Tier dropdown lists only seat types that the plan already owns. Her plan has no Premium seats, so one must be purchased first. Among built-in roles, Owners and Primary Owners can purchase seats, as can members whose custom role has Billing set to "Can manage."

A plan that includes Premium seats but has assigned them all behaves differently. There, reassigning another user to Premium prompts the purchase of an additional seat.